**Project and workspace in the path for Google Cloud session events**

Three values are needed to build the address for posting events to a Claude Managed Agents session on Google Cloud (Anthropic managed): the Google Cloud project, the workspace ID and the session ID. Each one is written into the URL path, after `projects/`, `workspaces/` and `sessions/` respectively, and the example call sets `locations/global`. The result is the Google Cloud address of the beta Send Events endpoint:

```
POST https://claude.googleapis.com/v1/projects/$ANTHROPIC_GOOGLE_CLOUD_PROJECT/locations/global/workspaces/$ANTHROPIC_GOOGLE_CLOUD_WORKSPACE_ID/invoke/v1/sessions/$SESSION_ID/events
```